**Q: I deployed the Managed Agents MCP server. How do I connect it to claude.ai? I'm on a Team plan and can't find anywhere to paste a URL.**

For the `managed-agents/mcp-server-typescript` quickstart in Anthropic's claude-quickstarts repository, the path is Settings → Connectors → Add custom connector. Name it `Managed Agents`, use the URL `https://<your-deploy>/mcp`, and choose Bearer token authentication with your `MANAGED_AGENTS_MCP_TOKEN`.

The missing field probably comes from your plan. According to the quickstart, adding a connector by URL in Team and Enterprise organizations is typically org-admin only, and individual users see a curated directory instead. An admin adds the URL and token once in org settings, and the connector then appears in every member's list to enable.